Noor, the only DevOps engineer at a small nonprofit, needs to make an automation account the admin of one workspace today. Writing a program for a single change seems excessive, so she wants a terminal command.

The Claude API's beta Add Workspace To Service Account method works with curl:

```bash
curl https://api.anthropic.com/v1/organizations/service_accounts/$SERVICE_ACCOUNT_ID/workspaces \
    -H 'Content-Type: application/json' \
    -H 'anthropic-version: 2026-10-21' \
    -H "Authorization: Bearer $ANTHROPIC_API_KEY" \
    -d '{
          "workspace_id": "workspace_id",
          "workspace_role": "workspace_admin"
        }'
```

She sets `SERVICE_ACCOUNT_ID` to the service account's ID and replaces the `"workspace_id"` placeholder value with the workspace's tagged ID. Despite its name, `ANTHROPIC_API_KEY` must hold an OAuth access token with the `org:admin` scope, from `ant auth login --scope org:admin` or a workload identity federation rule. An Admin API key is not accepted.